A firewall change request lands at a cold-storage warehouse operator with an empty field: "Traffic to allow." The engineer filing it is about to link claude.ai to a temperature-log MCP server from a locked-down Linux VM.

For a Claude Enterprise MCP tunnel deployment, the answer has two parts. The firewall must allow DNS, and it must allow outbound connections on TCP 443 to the required hostnames.

A second control is handled by someone other than the network team. If the organization has an IP allowlist, an Owner adds the egress address, meaning the address that the traffic leaves from. That is the address of the deployment or of its forward proxy. The engineer finds the address and passes it to the Owner. An organization with no IP allowlist has nothing to add and needs only the firewall rules.